**I think I've confirmed a vulnerability in something from anthropics/claude-code-playground. My guess is I shouldn't open a public GitHub issue for it. Is that right, and where does it go?**

Your guess is right. The security policy of anthropics/claude-code-playground asks that any validated vulnerability be reported through the HackerOne submission form rather than in a public issue. HackerOne is the platform on which Anthropic's security program is managed, according to that policy. The form it links to is at https://hackerone.com/4f1f16ba-10d3-4d09-9ecc-c721aad90f24/embedded_submissions/new. The request is worded for validated vulnerabilities, which fits a finding that you have already confirmed.